The lbo-model skill in Anthropic's anthropics/financial-services repository defines a default fill palette for LBO (Leveraged Buyout) models, used unless the user or template specifies other colors. Section headers get dark blue `#1F4E79` with white bold text. Column headers get light blue `#D9E1F2` with black bold text. Input cells are light grey `#F2F2F2` or just white, and formula cells are white with no fill. Key outputs such as IRR, MOIC and Exit Equity get medium blue `#BDD7EE` with black bold text.